After a restart of Claude Desktop on third-party (3P) 20.10192.0 or later, Claude can keep creating and saving designs and decks in a task without asking, because the user's earlier **Allow for this task** approval stays attached to the task. Signing out and back in as the same user keeps it too. Three events cancel it: deleting the task, a message in the task from another person, and a sign-out where the sign-in doesn't identify the user, such as an API key. Upload approvals never outlast quitting the app. On versions before 20.10192.0, no such approval does.